Restricting the tools that Claude Code may use across a team is done differently depending on how the team accesses it. With Claude Console/API, IT distributes settings to each developer's machine through MDM (Jamf, Intune) or config management (Ansible, Puppet and similar), since Console lacks a built-in interface for such policies. Claude Enterprise provides that interface: a native UI where admins define the allow/deny rules of `managed-settings.json`.